`stop_reason: "server_timeout"` is a beta value in the Claude Messages API. It applies to requests that have Resumable Messages enabled, a beta feature that lets one turn span several requests, and it means that the API ended the request at or before its server timeout. Treat the response as truncated. If `stop_details.resumption` has the type `available`, the application resumes the turn.